Child threads and workflow run threads are handled alike by a client of Claude Managed Agents (beta). A workflow run is the execution of a program that the agent wrote to run many agents, and each agent gets a thread. You can list those threads, read them, and stream them. Their tool calls are answered from the primary stream, which is the session's event stream. To stop the threads, ask the agent to stop the run.